**`usage` data as the basis of an eval cost estimate**

`usage` is the data to read after a measured run when pricing an eval of a Claude application. The procedure has three steps: execute at least one pilot (a small real run of the eval), read `usage` from it, and multiply up to the full eval. The multiplication starts from the pilot, not from a survey of historical logs. Skipping the measurement is risky because guessed token counts are routinely wrong by 3-10×.